**The `confirm` option: one gate, available on both toolsets**

`confirm` is a constructor option on the beta browser and computer toolsets in Claude's Python and TypeScript SDKs. Its value is a callable that approves or refuses each call. When the call belongs to the computer toolset, the callable is given the tool and that tool's input and nothing from the screen. A `left_click` at some point therefore looks the same to it whatever sits under the pointer.

```python
desktop = MyDesktop(display, confirm=confirm)  # MyDesktop is your driver class
```